**Nightly cron task that talks to an agent session**

*I've been steering a Claude Managed Agents session by hand with `ant beta:sessions connect` and it works nicely. Now I want a cron task to post a message each night and log whatever happens. Can I put the same command in the crontab?*

That command is the wrong fit. The terminal view of `ant beta:sessions connect` requires an interactive terminal, and an unattended script doesn't provide one. The `ant` CLI has two other commands for scripted work with a session's events: `ant beta:sessions:events send` for sending events to the session, and `ant beta:sessions:events stream` for streaming its events. Build the nightly task on those two, and keep `connect` (CLI version 1.32.0 or later) for the times when you're at the keyboard.